A hiking-trail map site has one sentence to add to its Claude coding agent's instructions: write tests every time. The developer's first idea is to create a second agent with the longer text and swap IDs throughout the app.

Claude Managed Agents has an update call for this. In PHP it takes the agent's ID, its version and the new system prompt:

```php
$updatedAgent = $client->beta->agents->update(
    $agent->id,
    version: $agent->version,
    system: 'You are a helpful coding agent. Always write tests.',
);
echo "New version: {$updatedAgent->version}\n";
```

Each version of an agent is immutable, so the existing version is not edited. An update that changes the agent produces a new version, which `$updatedAgent->version` reports. Code that starts sessions with an explicit `'version'` in the `agent:` array can pass that value to use the new prompt.